**Decision guide: web connector or desktop extension for Claude?**

Connectors give Claude access to the tools where you keep your work, and they come in two kinds. A web connector reaches a cloud service. A desktop extension is a local tool that runs on your own computer through the Claude Desktop app. To choose, ask where the work lives.

**The work is in a service hosted on the internet.** In most cases, use a web connector. Notion pages and Slack channels are typical examples, and Gmail, Google Drive, Asana, Linear and Stripe also connect this way.

**The work is in local files or tools on your computer.** In most cases, use a desktop extension. Extensions let Claude interact with your file system, local applications and native features on macOS or Windows. Examples include:

- local file access, for reading and organizing documents
- browser control, for automated web tasks
- native application integration, for working with desktop apps on your computer

**Check how you use Claude.** Desktop extensions require the Claude Desktop app rather than the web interface. If your task points to an extension and you normally open Claude in a browser, you need to install the app first.

**See what is available.** Anthropic maintains a connectors directory that holds both kinds in one place. You can search it, or filter it by category or by type, which helps once you know whether you want a web connector or a desktop extension.